Curious about how strict the login service is, a developer at an auction house generates a key pair on his laptop, signs a token that imitates the cataloging agent, and submits it. It comes back with an access token.

That result means the service isn't ready for workload authorization grants, the JWTs that a self-hosted Claude Managed Agents deployment signs and trades for access tokens. A self-signed grant must fail on its signature, and so must a self-signed client assertion.

The fix is to verify each grant only under the key set that the authorization server trusts for the grant's `iss`, and to accept four algorithms: `RS256`, `ES256`, `ES384`, and `ES512`. The server also reads the `typ` header and requires this value, which comes from the Workload Authorization Grant draft specification:

```json
{ "typ": "oauth-wag+jwt" }
```